**Writing an Agent Skill test case as data**

Suppose a developer wants to confirm that Claude, using a PDF Agent Skill, reads a file with a suitable tool, misses no pages, and saves readable text to `output.txt`. Those checks can be recorded as data beside the Skill name, the request and the input file. The example JSON evaluation below does so with four fields: `skills`, `query`, `files` and the rubric, `expected_behavior`.

```json
{
  "skills": ["pdf-processing"],
  "query": "Extract all text from this PDF file and save it to output.txt",
  "files": ["test-files/document.pdf"],
  "expected_behavior": [
    "Successfully reads the PDF file using an appropriate PDF processing library or command-line tool",
    "Extracts text content from all pages in the document without missing any pages",
    "Saves the extracted text to a file named output.txt in a clear, readable format"
  ]
}
```